**How do I list Compliance API calls made by one specific key ID?**

Use a server-side filter plus a client-side one. First narrow the Claude Compliance API's Activity Feed by activity type:

```
GET /v1/compliance/activities?activity_types[]=compliance_api_accessed
```

Then, in your own code, keep the activities whose `actor.type` is `api_actor` and whose `actor.api_key_id` matches the key you're investigating. In Python, with `activities` holding the returned activity objects and `key_id` holding the compromised key's ID:

```python
hits = [
    a for a in activities
    if a["actor"]["type"] == "api_actor"
    and a["actor"]["api_key_id"] == key_id
]
```

Treat `hits` as possibly incomplete. Some Compliance API calls, successful ones included, leave no activity in the feed, so an empty list doesn't show the key was unused.